**The menu names do not match the instructions**

Marcus, a paralegal whose firm has Claude's Team plan, is following a colleague's steps for moving saved context into Claude, but the labels on his screen differ from hers. Claude has two memory experiences, new and legacy, and the settings show which one an account has.

- **New memory experience:** he sees **Settings > Memory**, or, in the updated Settings layout, a **Memory from chats** setting in **Settings > Your Claude**.
- **Legacy memory experience:** he sees **Memory** in **Settings > Capabilities**, or, in the updated Settings layout, a **Generate memory from chat history** setting.

Marcus finds **Generate memory from chat history**, so he is on the legacy experience and should follow the instructions for legacy memory users. The new experience is available on all plans, but a small number of Team and Enterprise organizations still use the legacy one.